Trusting an organization in Claude Managed Agents (beta) makes its API keys and access tokens work in your `limited` sandboxes like those of the session's organization. Two exceptions remain: calls that fail with any organization's key, and calls that trigger another organization's Claude Code routine. Trust doesn't make the keys permanent, so move their remaining calls out and remove them as a separate job. Malicious sandbox code can send your data to a trusted organization. The list is unavailable when the session's organization has HIPAA readiness on, is on Claude Platform on AWS or Claude Models on Google Cloud (Anthropic managed), or belongs to a K-12 school or district.